*From a reviewer, tersely:* Full list of checks before an Agent Skill ships in an enterprise?

**Answer:** The review checklist has eight steps, for third-party and internally written Skills alike:

1. Read everything in the Skill directory.
2. Run scripts in a sandbox and verify that their behavior matches the stated purpose.
3. Look for adversarial instructions.
4. Search for external URL fetches and network calls.
5. Verify that no credentials are hardcoded.
6. Identify the tools and commands the Skill tells Claude to run.
7. Confirm redirect destinations, meaning that external URLs point to expected domains.
8. Verify that no data exfiltration patterns are present.

Complete all eight before the Skill is deployed.